The recipe-import agent at a meal-planning app was frozen while its developer fixed a parsing bug. With the fix done, she looks for an SDK method to switch it back on and finds none. On a self-hosted Claude Managed Agents server, unpausing is an HTTP request:

```bash
curl "$ANTHROPIC_BASE_URL/v1/agents/agent_local_011CYm1BLqPXpQRk5khsSXrs/unpause" \
  -sS \
  --fail-with-body \
  -X POST \
  -H "x-api-key: $ANTHROPIC_API_KEY" \
  -H "anthropic-version: 2026-10-21" \
  -H "anthropic-beta: managed-agents-2026-04-01"
```

Here `x-api-key` carries the server API key. With a single sign-on token, she sends `Authorization: Bearer $ANTHROPIC_AUTH_TOKEN` in place of that header. Success returns the agent with `status.type` set to `active`. If she copies any other Managed Agents request, she must point it at `$ANTHROPIC_BASE_URL`. Sending it to `https://api.anthropic.com` hands her token or her server's key to Anthropic.